Three situations keep you from switching an Amazon Bedrock account to `none` right away during zero data retention (ZDR) setup. Claude Fable on the account or project means no change, since `none` can block it. A model whose `allowed_modes` lacks `none` also means no change. Enterprise Frontier Safeguards on the account or a project means asking the Anthropic account team first. Otherwise, look up `allowed_modes`, record the existing mode, apply `none` per endpoint, and finish with test requests for unfound models. Together these make up the step "Check the models and set the retention mode", done in each region you use.